# Lint rules for code that builds cached Claude Messages API requests

A shared request builder can catch several prompt caching errors before a call goes out. In these rules, a *breakpoint* is a `cache_control` field, and a *pre-warm* is a request with `max_tokens: 0`, which reads the prompt into the model, writes the cache at any breakpoint, and returns immediately with nothing generated.

**Rule 1: a pre-warm keeps its placeholder.** It still contains a user message with non-whitespace content, `"warmup"` for instance. That message is never answered.

**Rule 2: no breakpoint on the placeholder.** An entry written there is keyed to the placeholder text, and the follow-up request won't hit it.

**Rule 3: no top-level `cache_control` in a pre-warm.** That setting is automatic caching, which picks the last block, and in a pre-warm the last block is the placeholder. Mark the final block shared with the follow-up explicitly, typically the system prompt or tool definitions.

**Rule 4: same settings as real traffic.** The thinking configuration and `output_config.effort` are rendered into the prompt, so a mismatch can write an entry that production requests never hit. Separately, `thinking.type: "enabled"` makes a `max_tokens: 0` request fail with `invalid_request_error`.

**Rule 5: longer lifetimes first.** A request may combine 1-hour and 5-minute breakpoints only if the 1-hour entries precede any 5-minute ones. This Python helper checks a list of blocks given in prompt order:

```python
def ttl_order_ok(blocks):
    seen_short = False
    for block in blocks:
        control = block.get("cache_control")
        if control is None:
            continue
        if control.get("ttl") == "1h":
            if seen_short:
                return False
        else:
            seen_short = True  # 5 minutes is the default
    return True
```